Whether a price target should move after earnings is decided once a new fair value has been worked out. Reaching that value involves rerunning the discounted cash flow (DCF) model on the updated cash flows and refreshing the multiples of comparable companies, a refresh that applies only if the peer group has reported. All of it builds on the newly updated estimates. The sequence is Step 10, Update Valuation & Price Target, of the earnings-analysis skill in Anthropic's earnings-reviewer plugin.